A real estate asset manager processes nothing but subleases. The general legal summary he gets is organized, yet he still digs through each contract for the security deposit and the landlord consent terms.

Domain-specific guided summarization suits him. In the Claude Cookbook guide "Summarization with Claude" (August 2024), guided summarization lists in the prompt the aspects a summary must cover. The general version can be given any type of document, while the domain-specific version is tailored to one type so the model focuses on its most relevant legal terms and concepts. It is most relevant for a specific use case where the values to extract are explicitly known. The guide's Python sublease prompt, sent through the Messages API with `claude-sonnet-5-5` as the default model, asks for parties, property details, term and rent, responsibilities, consent and notices, and special provisions, with "Not specified" for anything not explicitly stated.